An engineering manager is drafting her department's Claude Code plugin policy. She has entries for repositories and URLs, but one group of plugins loads from a skills directory, and she sees no address to write down for those.

The `skills-dir` marketplace source type covers them. Most marketplace sources carry a URL, repository, or path that locates a `marketplace.json`, but `skills-dir` has no fields, so the whole object is its type name:

```json
{
  "source": "skills-dir"
}
```

Its effect depends on the policy list. In `strictKnownMarketplaces`, the allowlist, it allows skills-directory plugins. In `blockedMarketplaces`, the blocklist, it stops skills-directory plugins from loading.

It doesn't work for registering a marketplace. In `extraKnownMarketplaces` it fails to load with `Unsupported marketplace source type`, and `claude plugin marketplace add` never produces it.